**Telling that an Agent SDK tool hook fired in a subagent**

When a Claude Agent SDK hook on a tool call runs inside a subagent, its input carries two extra values about the agent. These come in addition to three fields a callback can count on for any event: `session_id`, `cwd` and `hook_event_name`. A Python callback can look for the extra values in its first argument:

```python
async def note_subagent(input_data, tool_use_id, context):
    print(input_data.get("agent_id"), input_data.get("agent_type"))
    return {}
```

TypeScript callbacks get them too, and the subagent-only fields are named `agent_id` and `agent_type`.